A snowplow-routing service has a shared HTTP helper that sets a credential and nothing else. Its developer is adding calls that list and archive MCP tunnels on Claude Platform (research preview) and wants to define the common headers once instead of patching each call.

Every request to the Tunnels REST API at `/v1/tunnels` requires the same three headers, which makes the helper the right place for them:

```
anthropic-beta: mcp-tunnels-2026-06-22
anthropic-version: 2026-10-21
Authorization: Bearer <token>
```

The two dates differ, so each should be copied carefully: `2026-06-22` belongs to the beta header and `2026-10-21` to the version header. The `<token>` is the access token exchanged through Workload Identity Federation (WIF), with the `workspace:manage_tunnels` scope. An Admin API key cannot take its place. These headers are for Claude Platform; a tunnel in Claude Enterprise has its own tunnel credentials.